Mei has inherited an older landing page at the bike shop where she handles the website. It was imported into Unbounce as a Classic page, its elements are absolutely positioned, and she wants a responsive version.

The mcp-modernize skill addresses this case. It is one of four skills in the Unbounce Landing Page Builder plugin, which is listed in the Claude marketplace. The skill rewrites an imported, absolutely-positioned Unbounce Classic page variant as clean responsive HTML, and it does the work through Unbounce MCP. According to its description, it is meant for use when a user asks to modernize a page or to make a page responsive, among other requests. With the plugin added to Claude, Mei's request to make the imported variant responsive is one the skill was written for.